**`anthropic.message.stop_reason` across a tool-runner loop**

`anthropic.message.stop_reason` on each `anthropic.messages.create` span shows how a request ended in a traced Claude Python SDK tool-runner loop (`client.beta.messages.tool_runner()`). The value `tool_use` marks a request where Claude asked for a tool; in content mode, which records messages on spans, `gen_ai.output.messages` then holds a `tool_call` part with the arguments Claude chose. The final request ends with `end_turn`. Its `gen_ai.usage.input_tokens` has grown by the tool call and result, the visible cost of the round trip. These OpenTelemetry attributes are in beta.